Fatima manages engineering for an online tutoring startup, and she has been asked how long the work inside each thread of their Claude Managed Agents sessions takes. Looking through the Claude API's beta types for session threads, she sees two similarly named objects and needs to pick the one about time.

The object she wants is `BetaManagedAgentsSessionThreadStats`. It holds timing statistics for a session thread. The other object, `BetaManagedAgentsSessionThreadUsage`, answers a different question: it holds the cumulative token usage for a session thread across all turns.

Fatima tells her developer to build the timing report on `BetaManagedAgentsSessionThreadStats`, since the word "Stats" in that name refers to timing, and to leave the usage object for questions about tokens.